**Q: How do I get rid of the 400 saying effort cannot change when thinking is disabled? Go SDK here.**

Either omit the thinking field, which is `Thinking` in the Go and C# SDKs and `thinking` elsewhere, or send adaptive thinking:

```json
"thinking": {"type": "adaptive"}
```

The error comes from per-message effort, the beta Claude API feature that changes the effort level mid-conversation through a `system` message (header `mid-conversation-output-config-2026-07-01`). It applies to these combinations of model and setting:

- Claude Opus 5 with `thinking: {"type": "disabled"}`
- Claude Haiku 5.5 with `thinking: {"type": "disabled"}`
- Claude Sonnet 5.5 with `thinking: {"type": "between_tools"}`

Check which of these your request matches, change the thinking setting, and leave the effort message as it is.